Thousands of rows returned midway through a task do not have to occupy the model's context window. When Claude's script calls a tool from a code execution container, the intermediate result stays with the code, and Claude sees the final output after execution has fully completed. On the Claude API this is a property of programmatic tool calling, which needs code execution version `code_execution_20260120` or later.